**Post-incident review: a false "unsupported version" alert on a Claude Enterprise MCP tunnel**

*What happened.* Our inventory dashboard flagged the MCP tunnel stack in the staging cluster as out of support. That stack consists of a Helm chart, a proxy image and a tunnel client image, and it had been installed with `helm`. The alert rule read the two image versions, found `v0.4.9` for the tunnel client and `v1.0.0` for the proxy, and compared each with 3.0.0. Both numbers were lower, so the rule paged the on-call engineer.

*Cause.* The rule treated 3.0.0 as a floor for every component. The number is a Helm chart version, and releases of the tunnel stack are listed under the chart version. The images carry version numbers of their own. Release 3.0.0, dated December 15, 2026, combined chart `3.0.0` with exactly the two image versions that triggered the alert.

*How it was resolved.* The engineer ran this command, which reports the chart version of an install made with `helm`:

```bash
helm list -n mcp-tunnel
```

It showed chart 3.0.0. Anthropic supports that chart and later ones, and it supports the images that belong to those releases. An image is therefore judged by the release it ships in, and a `v0.4.9` tunnel client from release 3.0.0 is covered.

*Follow-up actions.*

1. The alert now compares the chart version with 3.0.0 and no longer applies that threshold to image versions.
2. The threshold moved from the rule's code into an editable setting. Anthropic can raise the minimum, and it gives notice before doing so.
3. One named owner updates the setting when such a notice arrives, and rechecks the chart and its images together.